**Q: I computed a careful cost estimate for a Claude tier and it lands 30% over the bar. That proves it can't win, right?**

It doesn't. A bare point estimate cannot establish that a tier is unable to come in under the bar. In measured Claude model × effort searches, cost projections have missed by about 2× on the optimistic side and 2.8× on the pessimistic side, and a 30% overage sits well inside that spread.

This is why the cost-plausibility screen, the step that decides which tiers stay in the grid, works with the documented error band. The question it asks is whether any projection within that band puts the tier's low-effort cell under the next tier down's medium-effort cell. If one does, the tier stays.